**Q: I'm new to Claude plugins and I'm looking at Logo Generator. One of the things inside it is named `brand-mark-drawing-megascenes`. When does that come into play, and what would I get back from it?**

That component of the Logo Generator plugin is meant for the moment when someone wants a finished vector brand mark. Its description in the Claude marketplace reads: "Use when the person wants a finished vector brand mark: create the finished file with MegaScenes and give them its file link." In practice it directs Claude to do two things, namely produce the completed file using MegaScenes and then pass you the link to that file. It ships alongside the plugin's other component, Logo Generator Megascenes, which connects to megascenes.com.